A tool's `inputSchema` tells a Model Context Protocol (MCP) client which arguments carry the `x-mcp-header` annotation and must be mirrored into `Mcp-Param-*` HTTP headers. Under SEP-2243 (created 2026-02-04, Final), which covers the Streamable HTTP transport, clients MUST build these headers from the most recently obtained `inputSchema` for the tool. A client that has never obtained the schema SHOULD send its request without any `Mcp-Param-*` headers. The SEP records the design as accepted, and later changes belong to the current MCP specification.